Questions about a small business's runway, burn rate, revenue or spending can be answered by Claude from the business's own bookkeeping records. The same goes for profit & loss, balances, top customers and recurring expenses. Claude retrieves these figures through the SuperBooks connector, which is listed in the Claude marketplace and works from the user's SuperBooks account.